A fixed pause before cleanup was the workaround at a car-wash scheduling startup: the agent finishes a staffing plan, the code sleeps, then it shelves the session as the manager requested. The developer would rather check than guess.

With Claude Managed Agents, the stream's `session.status_idle` event arrives slightly ahead of the status that queries return, so an immediate archive or delete can fail with a 400. Polling resolves it. This TypeScript tries up to 10 times, 200 ms apart:

```ts
let s
for (let i = 0; i < 10; i++) {
  s = await client.beta.sessions.retrieve(session.id)
  if (s.status !== 'running') break
  await new Promise(r => setTimeout(r, 200))
}
if (s?.status !== 'running') {
  await client.beta.sessions.archive(session.id)
}
```

The same wait belongs before a delete. If the session is still running after about 2 seconds, don't archive; let it settle or escalate. This status check is insufficient while a workflow run is open.